Only one arrangement escapes the zero data retention (ZDR) restriction on agents that chat while their tools run in Claude Managed Agents: Managed Agents that are self-hosted and under Legacy ZDR. In every other arrangement, the feature behind that behavior is not eligible for ZDR. The feature is async tools, available in beta on select models with the beta header `managed-agents-2026-04-01`.